WIF, short for Workload Identity Federation, lets a workload running on Google Cloud trade a Google-signed identity token for a short-lived Claude API access token. Setup has two parts on the Anthropic side. The Google issuer, `https://accounts.google.com`, is registered with Anthropic, and the workload's Google service account is bound to an Anthropic service account. After that, the workload performs the token exchange itself. Anyone using Claude Models on Google Cloud (Anthropic managed) skips this setup and authenticates with Google Cloud credentials.